**Q: How long should a Zoom Video SDK join token stay valid?**

About ten seconds, going by the Video SDK authorization reference in the partner-built Zoom plugin for Claude, which recommends short-lived tokens for security. The token is a JWT (JSON Web Token), and two claims control its timing: `iat`, the issued-at timestamp, and `exp`, the expiration timestamp. The recommended values put `iat` 2 hours in the past and `exp` 10 seconds from now. The reference considers the 10-second window sufficient because the token is generated just before joining.

```javascript
const iat = Math.floor(Date.now() / 1000) - 7200; // 2 hours in the past
const exp = Math.floor(Date.now() / 1000) + 10;   // 10 seconds from now
```